**Keeping a proposed edit relevant and in bounds**

A suggested change is useless if it edits an outdated version, touches something the user declared off-limits, or chases the wrong number. Three inputs address this when a Claude-powered app is tuned against a fixed eval: the artifact as it currently stands, the agreed scope with its off-limits list, and the round's target metric. In the first round the target is the goal agreed up front plus the guardrail metrics it must hold. All three go to the hill-climbing analyzer subagent.